**Q: If I simply never answer a confirmation in Managed Agents, the thing the agent wanted to do can't happen, correct?**

That holds for the specific call only. In Claude Managed Agents (beta, header `managed-agents-2026-04-01`), a session with async tools has the agent calling tools from scripts. A call that needs confirmation doesn't start until you allow it, but the agent, its other scripts, and the script's other calls can continue. Before you answer, the agent can reach the waiting call's goal in another way. Plan for that: an unanswered confirmation blocks one route to the outcome, so consider which other calls available to the agent could produce the same result.